How can an hour-long background job outlive a stretch of API failures? In an async tool loop on the Claude Messages API, the SDK's retries alone may run out first: the 10 in Anthropic's tutorial program usually take under a minute. The answer is a second layer in the application. While tool calls are still running, it repeats the failed request, pausing between attempts and giving up at a set limit. The failures to catch for this purpose are overload errors and connection errors.